The Enterprise Admin Console is where an organization can manage Claude Desktop, and it can also manage Claude for Microsoft 365, the add-in that covers Claude for Excel, PowerPoint, Word, and Outlook. For the add-in, the console does two jobs: an admin turns on sign-in from the add-in there, and manages the add-in's settings there. The console's settings for the add-in apply only to members who sign in to that organization.